An investor reviewing a startup pitch asks herself why a company built on someone else's general-purpose model wouldn't simply be overtaken by that model. She wants an argument from a founder working in a field where mistakes are expensive. Federation's CEO and founder offers one at Code w/ Claude 2026, in the session "The 1% problem." Its description presents trade compliance as a field "where one wrong answer costs millions" and "where domain expertise creates a moat foundation models alone can't cross." In that framing, the moat, meaning the lasting competitive advantage, comes from expert knowledge of the field. The description pairs the argument with a result: a 2-person team, building on Claude, reached #1 on Alibaba's global HS classification benchmark. Both the argument and the ranking are the session description's claims.